Cash and Margin are examples of row types under which Schwab can list the same security. Schwab lists a security once for each way it is held, so one holding can come back in more than one row. The Schwab read rules in Anthropic's Claude for Financial Advisors plugin tell Claude to return those rows as one holding. Claude adds the rows' quantities, market values and percentages together and says in `notes` which holdings it combined.